OAuth Client ID Metadata Documents let a Model Context Protocol (MCP) client use an HTTPS URL as its client identifier. That URL points to a JSON document containing the client's metadata, so an identifier such as `https://app.example.com/oauth/client-metadata.json` both names the client and locates its description. In MCP authorization version 2026-07-28, the approach addresses the common scenario in which servers and clients have no pre-existing relationship.